**Separating tokens minted for Anthropic from tokens every pod already holds**

Kubernetes pods all come with a default-audience token already projected. A Claude API federation rule that checks only the subject matches those tokens as well as the ones projected for Anthropic. To have Anthropic turn the default tokens away, Workload Identity Federation (WIF) rules should always check whom the token was issued for, using a value such as `https://api.anthropic.com`. The rule field for that check is `audience`, and the pod's `serviceAccountToken` projection should be given the same value.